A dynamic workflow in Claude Code is a JavaScript script that orchestrates many subagents at once, a subagent being a worker that Claude spawns. The user describes a task, Claude writes the script for it, and a runtime executes the script in the background. The session stays responsive for the whole run. Dynamic workflows are available on all paid plans, with Anthropic API access, and on Amazon Bedrock, Google Cloud's Agent Platform and Microsoft Foundry; on Pro they are turned on from the Dynamic workflows row in `/config`.